**Final message after a streaming tool run in Go**

Once Claude and my tools have finished going back and forth, I want the last message as an object. Must I accumulate events myself with the streaming tool runner?

**Answer:** No. The beta streaming tool runner in the Anthropic Go SDK builds each message for you, and `runner.LastMessage()` returns the last one after you have iterated `runner.AllStreaming(ctx)`:

```go
runner := client.Beta.Messages.NewToolRunnerStreaming(tools, anthropic.BetaToolRunnerParams{BetaMessageNewParams: params, MaxIterations: 5})
for events, err := range runner.AllStreaming(ctx) {
    if err != nil { log.Fatal(err) }
    for event, err := range events {
        if err != nil { log.Fatal(err) }
        fmt.Print(event.Delta.Text)
    }
}
message := runner.LastMessage()
```

Manual accumulation with `message.Accumulate` is the pattern for a plain stream from `client.Messages.NewStreaming`. In the code above, `tools` is a `[]anthropic.BetaTool` and `params` is a `BetaMessageNewParams`.